Accept Edits mode in Claude Code auto-approves file edits for the rest of the session, where a session is one run of `claude` from launch to exit. The approval covers file edits only: other actions, such as shell commands, still prompt for approval. The mode is useful once you trust the direction of the work and no longer want to confirm every diff. Toggle it with Shift+Tab, though shortcuts vary slightly by terminal and IDE.